# Timeline: one Admin API key across its creator's last three months

This timeline follows an Admin API key in a Claude Enterprise (claude.ai) organization. Priya, who holds an administrative role, created it in claude.ai for a nightly directory report.

**March: Priya steps down.** Her role is lowered in claude.ai organization settings. The Admin API could not have done this, as it cannot modify a member who holds an administrative role and can assign only `user` or `managed`. The nightly report runs as usual, because a downgrade leaves each key active with its original scopes.

**April: nothing lapses.** A colleague assumes that the key will age out. A key created in claude.ai has no expiry date.

**May: Priya leaves.** She is deprovisioned through the identity provider, which ends her own access. Direct removal from the organization would have done the same. The report still runs, since Admin API keys belong to the organization and are not tied to an individual user. The secret also remains usable by anybody who kept a copy, which is why offboarding a key creator includes replacing the keys.

**The same week: replacement.** The team takes three steps:

1. It creates a new key.
2. It switches the nightly report to the new key.
3. It deletes the old key.

For the deletion, the team opens https://claude.ai/admin-settings/api-access, the page named **API** under **Organization settings**, and removes the key from the **Keys** section. The API keys page at https://admin.claude.com/api-keys would have served equally well.